**Q: I've got the scopes for campaign contact lists in Zoom Contact Center. Do those let me add people to a list too, or is that something else?**

Adding people falls under a separate resource. The granular OAuth scopes reference in the Zoom plugin (Anthropic's knowledge-work-plugins repository) distinguishes the list from the contacts on it. The list uses `outbound_campaign_contactlist`, with read to get or list, write to create, update to update, and delete to remove. Individual contacts use `outbound_campaign_contacts` with the same four actions. Creating a list and then adding a contact to it takes two scopes:

```
contact_center:write:outbound_campaign_contactlist:admin
contact_center:write:outbound_campaign_contacts:admin
```